**Deciding what to change when a workspace refuses a CMEK key**

A refusal to attach a customer-managed encryption key (CMEK) to a Claude Platform workspace leads to one of two different decisions: change a setting on the workspace you have, or make a new workspace. The wording of the refusal tells you which.

**Change the retention setting** when the message is "CMEK keys can only be attached to workspaces in this organization that have inference data retention enabled." Your organization uses legacy zero data retention, known as Legacy ZDR, and a customer-managed key needs a workspace that retains data. Switching the workspace to **Standard data retention** comes first, and the attachment follows. Make the same change if the workspace offers no **Encryption key** setting at all, because workspaces that don't retain data lack it.

**Create a new workspace** when the message is "This workspace already has a different external key attached." A workspace's key can't be replaced, so a different key needs a workspace of its own.

| What you see | What to do |
| --- | --- |
| Message about inference data retention | Switch to **Standard data retention**, then attach |
| No **Encryption key** setting | Select **Standard data retention** first |
| Message about a different external key | Create a new workspace for the other key |

On Claude Platform and Claude Enterprise, attaching a key is one of the moments when Anthropic checks it, along with verifying it and viewing it on claude.ai. With an AWS KMS key, that check leaves four access-denied errors in CloudTrail, and they are expected.